# Configuration review: two Gateway keys for Claude Desktop on 3P

An administrator proposes these managed-configuration values for Claude Desktop on 3P with the Gateway provider.

| Key | Proposed value | Stated intent |
| - | - | - |
| `inferenceStreamIdleTimeoutSec` | `120` | Give up sooner on stalled streams |
| `inferenceGatewayAutoModeServerChecks` | `false` | Send no session details to the provider in Code |

**Comment 1: the timeout is out of range.** `inferenceStreamIdleTimeoutSec` (**Stream idle timeout**, since 1.44121.1) accepts integers from 300 to 1,800, and 300 is already the default. The number counts extra seconds of waiting for model output on a streaming response that delivers nothing but keep-alive pings. It has an effect only with the Gateway provider.

**Comment 2: look for a competing value.** If Claude Code's managed settings contain `CLAUDE_STREAM_IDLE_TIMEOUT_MS`, setting this key overrides it for sessions launched by the app.

**Comment 3: `false` is the wrong tool for the second intent.** `inferenceGatewayAutoModeServerChecks` (**Server-side Auto mode checks**, since 4.16336.0) is the boolean that sends session details so the provider reviews risky actions, and it is deprecated for Auto mode. The setting that keeps session details from the provider in Code is **Allow Auto mode**, turned off.

**Comment 4: know what `false` removes.** With the key off, Manual shell commands in the Claude tab run with no check. A built-in check handles other risky actions, but only until Anthropic ends it. From that point the apps disregard `false` for those actions, and the value applies only to shell commands outside Auto mode.

**Requested changes:** pick a timeout within 300 to 1,800 or drop the key, and turn off **Allow Auto mode**.